**Q: Anthropic asked us to stop zero data retention for an end customer, but `programs.efs.status` still reads `active`. Wait for the field to change?**

Act now. `programs.efs.status`, where a zero data retention (ZDR) customer's status appears on Claude Platform, doesn't show every refusal, so you stop ZDR whenever Anthropic tells you to, whatever the field says. Stopping ZDR means moving that customer's requests for models under your ZDR terms to 30-day retention. It's the same action you take when a scheduled status check calls for it, such as a `rejected` status or a `pending` status after the customer was `active`.